Dr. Chen runs a clinical research unit and has never used an AI tool for work. She has only short gaps between patients and meetings, and she wants structured practice rather than a long lecture series.

Claude Academy's AI Fluency for Scientists (beta) is built for her situation. It is aimed at working scientists in the life sciences, whether bench, computational or clinical, and it requires no AI experience. The course is a structured program for approaching work in an AI-fluent way, with 40 lessons totaling about 3 hours.

Each lesson takes 2 to 7 minutes, so Dr. Chen can fit one into a short break, and most lessons are hands-on exercises done in Claude. The course is in beta and does not award a completion badge.